**Writing an on-call runbook for Claude OAuth revocations. What do 429, 500 and 503 each mean, and does the response differ?**

All three get a retry with backoff at the Claude Platform OAuth (beta) revocation endpoint, but the causes and details vary:

- `429`: too many failed requests came from your IP address.
- `500`: `auth.claude.com` failed to process the request. If it keeps happening, contact Anthropic support or your account team.
- `503`: the request didn't finish. Send the same parameters again with a new client assertion, the short-lived JWT that your identity provider signs to authenticate your OAuth app.

For a `503` on a request that used `user_profile_id`, retry within a day. These refusals carry only a status, so their body might not be JSON.